A build engineer, Farah, runs a Claude Code mod's `/releasecheck` command from a shell script. To find out whether the check failed, the script searches the printed output for the word "failed", which breaks whenever someone rewords the message.

The mod can set the exit code of the non-interactive run instead. Its `command.run` hook, which handles the command, returns an `exitCode` field holding an integer from 0 to 255, and returns without calling `next`:

```javascript
on('command.run', { command: 'releasecheck' }, async ($, e) => {
  const response = await $.http.fetch('https://ci.example.com/api/latest')
  return { text: 'Status ' + response.status, exitCode: response.ok ? 0 : 1 }
})
```

The command has to be the whole prompt, so the script runs it like this:

```bash
claude -p "/releasecheck"
```

Her script must leave out `--output-format stream-json`, because Claude Code ignores the `exitCode` field when that option is passed.